**I've built up plenty of conversations and Cowork tasks in Claude Desktop. I assume they'll still be there once unified Claude is turned on?**

Yes, they remain. Unified Claude combines chat and Claude Cowork in Claude Desktop so that new messages go into one box without a choice of mode first. Your earlier chats and your earlier Cowork tasks both stay in the sidebar, according to Anthropic's Claude changelog. That holds for organizations on Amazon Bedrock, Google Cloud, or Microsoft Foundry, where unified Claude is on by default in current versions of Claude Desktop.